**Q: How many tool calls does one business-pulse report take, and does a single failure kill the run?**

A complete pulse, the report produced by the business-pulse skill in Anthropic's Small Business plugin, is typically 8–15 parallel calls. The skill instructs Claude to fire all of them in a single tool-call batch rather than one after another. One failure does not stop the run. If a call errors, the remaining calls proceed normally, and the source that failed is listed under "Sources unavailable" at the bottom of the pulse. That list shows which connected tools did not contribute data to the report.